A former claims handler, now testing agents, opens a desk_agent task from the latency cookbook in Anthropic's claude-cookbooks repository. The policy lapsed and was later reinstated, an endorsement was added partway through, and she needs to decide whether the accident was covered.

Step 9.1 of the fictional Acme Insurance manual decides it by dates. The date of loss must fall on or after policy inception. If the policy lapsed, a loss on or after the lapse date and before the reinstatement date is excluded under EXCL-07, while a loss on or after the reinstatement date is covered, so an accident on the reinstatement day itself passes. An endorsement counts only if its effective date is on or before the date of loss, and that holds wherever an endorsement matters later in the procedure. Coverage that was not in force gives the verdict DENY.